**Scope rulings for cost and latency goals**

A cost or latency goal in `/claude-api hillclimb` directs the eval loop at making a Claude app cheaper per request or faster while the headline metric holds. Under either goal, the levers that usually matter most are the choice of model and API parameters: `effort`, `max_tokens` and caching. Because so much of the possible gain sits there, each one needs an explicit ruling, in scope or out of scope, before the first round starts.